**Q: People keep mentioning MCP and I'd like to learn it properly, including writing a client. Is it part of the Claude course for Google Cloud's Vertex AI?**

MCP, short for Model Context Protocol, has a full module in the Claude Academy course "Claude with Google Cloud's Vertex AI". The "Model Context Protocol" module introduces MCP, covers MCP clients and walks through project setup. It then teaches defining tools with MCP, the server inspector and implementing a client, which is the lesson you are after. Resources get two lessons (defining them and accessing them), and so do prompts (defining prompts and prompts in the client). An MCP review and a quiz wrap up the module.